**Suggestions panel in the document-critique template**

The suggestions panel occupies the right side of the document-critique template in Anthropic's playground plugin. Its filter tabs are All / Pending / Approved / Rejected, and its header shows the count for each status. Every suggestion appears as a card with four parts: a line reference such as "Line 3" or "Lines 17-24", the suggestion text, action buttons, and an optional textarea for user comments. The buttons are Approve / Reject / Comment, or Reset if the suggestion has already been decided.